For a coding agent that runs tests and patches files, a developer has begun inventing schemas for "run this command" and "change this file". Anthropic already publishes schemas for these jobs.

Anthropic-schema client tools are the Claude API approach for standard dev operations: `bash` for shell commands, `text_editor` for file editing, `computer` for desktop control and `browser` for browser control. The reason to choose them over home-made equivalents is that the schemas are trained-in, which is what makes the calls reliable.

Anthropic supplies the schema only, and the application still handles execution. When Claude wants to run the test suite, the response contains a `tool_use` block. The agent's code runs the command in its own environment and sends the output back in a `tool_result` block, exactly as it would for a user-defined tool.